**Worked example: the same `/compact` at two different times**

A developer has a long Claude Code conversation and has just finished a task. Compaction, run with `/compact` or triggered automatically, replaces the message history with a summary. To write that summary, Claude Code sends a separate request that repeats the system prompt, tools and history and closes with a summarization instruction.

**Case A: compacting right away.** The prompt cache is warm, so the summarization request reads its prefix (the matching start of the request) from the cache. The cost is a fraction of what the context size suggests, and most of the time goes into generating the summary. On the next turn:

- The conversation layer is invalidated, since the shorter history shares no prefix with the old one.
- Project context such as CLAUDE.md is reloaded from disk, and its cache is rebuilt even though no file changed.
- The system prompt is current, so it is read from the cache.

**Case B: resuming the old session and compacting then.** The break outlasted the cache lifetime, so the history is reprocessed as uncached input, which makes this the most expensive time to compact. If the conversation's system prompt is out of date, Claude Code also switches to the current prompt and rebuilds that layer once.

Case A puts the overhead at a break between tasks that the developer chose, rather than wherever auto-compaction would trigger mid-task. Had the recent work been a dead end, `/rewind` would fit better, because it cuts back to a prefix that is already cached.

A long conversation left idle on the one-hour cache TTL (time to live) may also be compacted by Claude Code itself. On v2.1.290 or later, setting `idleCompaction` to `false` prevents that.